Turning an assessed prior authorization request into a final decision and a letter to the provider produces two files: `waypoints/decision.json` and `outputs/notification_letter.txt`. Along the way, the earlier assessment is loaded, its recommendation is confirmed or overridden, decision-specific content is generated and the audit trail is documented. By the skill's own estimate, this takes 1-2 minutes. The stage is Subskill 2 (Decision & Notification) of the prior-auth-review-skill in Anthropic's anthropics/healthcare repository, with its instructions kept in `references/02-decision-notification.md`.